# Design Note: One Shell, Three Destinations for `ant`

Our team uses Anthropic's `ant` CLI against the Claude API with an API key, against Claude Models on Google Cloud (Anthropic managed), and against Claude Platform on AWS (`ant` 1.42.0 or later, newer for `ant apply`). Because `ant` uses the first credential that matches, we keep a separate environment for each and never export them together.

**API key.** This is the simplest environment: `ANTHROPIC_API_KEY` is set.

**Google Cloud.** It sets `ANTHROPIC_GOOGLE_CLOUD_PROJECT` and `ANTHROPIC_GOOGLE_CLOUD_WORKSPACE_ID`; one-off commands can pass `--google-cloud-project` and `--google-cloud-workspace-id`. Signing in with `ant auth login` is not relevant there, and these settings can be outranked by other credentials.

**AWS.** This environment ranks below both of the others, so it must be clean: no `ANTHROPIC_API_KEY`, `ANTHROPIC_AUTH_TOKEN` or `ANTHROPIC_PROFILE`, no `--profile` flag, no Workload Identity Federation variables, and none of `ANTHROPIC_GOOGLE_CLOUD_PROJECT`, `ANTHROPIC_GOOGLE_CLOUD_WORKSPACE_ID` or `ANTHROPIC_GOOGLE_CLOUD_LOCATION`. After switching, `ant auth status` should show AWS as active.

Three things select AWS: the workspace ID, `--aws-region`, or an AWS API key. A lone `AWS_REGION` does not. Engineers who want a key from the AWS Console in place of SigV4 signing supply it through `ANTHROPIC_AWS_API_KEY` or `--aws-api-key-stdin`.

**Limits on AWS.** To change the gateway URL we use `ANTHROPIC_AWS_BASE_URL` or `--aws-base-url`, since `ANTHROPIC_BASE_URL` and `--base-url` have no effect. `ant auth login` doesn't apply, and `ant beta:worker` ignores the AWS settings.